New sessions stay blocked for an agent that risk detection has paused in self-hosted Claude Managed Agents. Risk detection reviews agents for risks, and its **Auto-pause** setting is what pauses them. To get the agent running, an administrator opens that agent's page in the console and clicks **Resume**. Two cautions apply: the sandboxes ended by the pause don't return, and another pause is possible at the next check.